Her shell prompt shows the current branch in every folder, and her editor scans repositories on open. A web developer at a library-catalog project is about to unpack `workspace-session.tar`, which she copied from a session of self-hosted Claude Managed Agents during a database restore.

The first step is to confirm that the copy worked. `tar -tf` should list the files that she expects:

```bash
tar -tf workspace-session.tar
```

The contents need careful handling. An agent wrote these `/workspace` files, so she treats them as untrusted. She unpacks the archive in an empty directory, away from her project checkout. She doesn't run `git` there, and that rule includes indirect runs through an editor or a shell prompt. In her case, she turns off the branch display and the editor's repository scan before she enters the directory.